Claude Tag can report which connections a Slack channel has. A user checks by posting this message in the channel:

```text
@Claude what can you access from this channel?
```

The check is useful before asking for warehouse charts, which require a data warehouse connection such as BigQuery or Snowflake. If the channel turns out to be missing a connection, an admin can add it.